The Zoom Probe SDK, as described by the probe-sdk skill in the partner-built Zoom plugin for Claude, is a tool for client-side diagnostics and readiness scoring. The capabilities that it assesses are those of the device, the network and the browser. The skill's routing guardrail draws a firm limit on this role: the Probe SDK is not the choice for joining a meeting or session.